A change of more than 5% in estimates usually brings a change in the price target as well, and a target that stays the same should be stated as maintained. An earnings update also needs to say how the valuation was reached, give a clear rationale for keeping or changing the rating, and tie the results back to the investment thesis. The 5% figure is a rule of thumb from best-practices.md, a reference file in the earnings-analysis skill of Anthropic's earnings-reviewer plugin (anthropics/financial-services).